Dmitri manages a warehouse and drags an inventory CSV into a brand-new chat with the spreadsheet analyst from the assistant-ui × Claude Managed Agents quickstart (anthropics/claude-quickstarts). He wonders whether the file will be in place by the time the analyst gets his question.

It will be. Dropping a CSV on the composer, the chat's message input, runs the attachment adapter in `lib/managed-agents/attachments.ts`. The adapter awaits `initialize()` so that a session exists, uploads the file to the Files API, and mounts it read-only into the sandbox with `sessions.resources.add`, where it lands under `/mnt/session/uploads/`. All of this happens before the message is sent. The message itself just tells the analyst where the file is. Dmitri sees the mounted file as a chip on the thread.